Lena runs a small publishing shop and wants a sharp picture of a brochure's first page to use as a cover image on her website. She has the PDF and a little Python.

An example for this appears in the pdf skill reference of the research agent in Anthropic's claude-agent-sdk-demos repository. It uses pypdfium2, a Python binding for Chromium's PDF library PDFium:

```python
import pypdfium2 as pdfium
from PIL import Image

pdf = pdfium.PdfDocument("document.pdf")
page = pdf[0]  # First page
bitmap = page.render(
    scale=2.0,  # Higher resolution
    rotation=0  # No rotation
)
img = bitmap.to_pil()
img.save("page_1.png", "PNG")
```

Index `0` selects the first page. Setting `scale=2.0` gives a higher resolution, which is what Lena needs for sharpness, and `rotation=0` leaves the page unrotated. The call `bitmap.to_pil()` converts the rendered bitmap into a PIL Image, and `img.save` writes it out as a PNG file.